Ravi sets up tooling for a research lab with a self-hosted git server. He has been sending new members a command to register the lab's plugin catalog in Claude Code, and he would like to write the registration down as configuration.

The `extraKnownMarketplaces` setting does that. Its value is a map: each key is a marketplace name, and each value is an object containing `source`, which says where Claude Code fetches `marketplace.json`. This entry registers a marketplace from a git repository at its `main` branch:

```json
{
  "extraKnownMarketplaces": {
    "your-marketplace": {
      "source": {
        "source": "git",
        "url": "https://git.example.com/your-org/your-marketplace.git",
        "ref": "main"
      }
    }
  }
}
```

The word `source` appears twice. The outer key holds the source object, and the inner key names its type, here `git`. Ravi replaces the name and URL with the lab's own.